A logistics company routes Claude Enterprise requests to its internal shipment-tracking MCP server through an MCP tunnel. After a leaked certificate key, the Owner archived the tunnel and the engineer stopped the stack that ran it. The admin checklist still shows several custom connectors whose URLs use the old tunnel's domain, and the team wonders whether to leave them.

The compromise response includes removing them, and the job belongs to an Owner (Owner or Primary Owner). The Owner opens **Organization settings > Connectors** at claude.ai/admin-settings/connectors and removes each custom connector that points at the tunnel domain. If those connectors are already gone, the step is skipped. Archiving a tunnel is permanent, so the old URLs aren't kept for later: the connectors are added again with new URLs once a replacement tunnel is set up.